On the platform named Amazon Bedrock, the progress updates beta is limited to Claude Fable 5.1, Claude Mythos 5.1, Claude Fable 5, Claude Opus 5.5 and Claude Sonnet 5.5, all through the Messages API. Progress updates are the brief notes that Claude writes between tool calls, shown by setting `thinking.display` to `"updates"`. Keep this platform apart from Amazon Bedrock (bedrock-runtime), which has a separate and longer list of nine models.